A solutions lead at a systems integrator finds that Anthropic's single reference setup does not quite match the range of clients she supports, and she asks whether other examples exist. AWS maintains related samples for Claude apps gateway, written for various customer environments. They sit in the aws-samples/anthropic-on-aws repository on GitHub, at https://github.com/aws-samples/anthropic-on-aws/tree/main/claude-apps-gateway. The README of the `examples/gateway/aws` directory in anthropics/claude-code points to this collection as related material. The two are distinct: the anthropics/claude-code directory holds one reference deployment with Amazon Bedrock as the upstream, offered as a working example to adapt, while the aws-samples collection is AWS-maintained. She can browse the AWS samples for one closer to a particular client's situation.